The **Claude Science** plugin can be used in any field of research. The **Claude Science: Life sciences** plugins have a more specific scope and cover multidisciplinary fields in biology, chemistry and clinical research. Both belong to Claude Science, which adds tools for scientific research to Claude, is in beta, and needs a Pro, Max, Ultra, Team or Enterprise plan.